**Q: My exploratory work hops between lots of bioinformatics resources. What does Claude Science offer when one database isn't enough?**

For exploratory work that crosses several sources, Claude Science can load broader Python toolkits as skills. Two of them are `bioservices` and `gget`.

`bioservices` reaches 40+ services, among them UniProt, ChEMBL, PubChem, Reactome, QuickGO, KEGG, Ensembl and BioMart. It suits pathway analysis or ID mapping across many providers through one unified interface.

`gget` covers 20+ databases, including Ensembl, UniProt, NCBI, ARCHS4, Enrichr, OpenTargets, PDB, AlphaFold and BLAST. Its role is the quick one-liner lookup: gene info, enrichment, a reference genome download or a fast BLAST.